**Q: I've had an account with one of these plugin services for ages. Sign in with Claude is only for creating brand-new accounts, right?**

No, it covers existing accounts too. Sign in with Claude, which Anthropic launched in beta on December 16, 2026, lets people use their Claude account with supported plugins, the connections between Claude and outside apps and tools. If you already have an account with a plugin, you can link to it with your Claude account. Anthropic presents this linking as a benefit for developers as well, saying it helps them get more of their existing users connected, in addition to helping them acquire new ones at sign-up.